Endpoint-managed settings, which are deployed directly to devices, are the best fit for organizations that run Claude Code on machines under MDM (mobile device management) or endpoint management. On enrolled devices they provide stronger security guarantees than the alternative, because the settings file can be protected from user modification at the OS level. Server-managed settings, delivered from Anthropic's servers on Claude for Teams and Claude for Enterprise plans, are best for organizations without MDM or for users on unmanaged devices.